**Our video-transcoding tool needs about eight minutes per file, and the agent built on the Claude API just sits there mute until it returns. Is that simply how tool use works?**

It doesn't have to be. The Claude API has async tools, meant for custom tools that take minutes. Your application answers the slow tool call right away with a placeholder saying that the work is underway, and it sends the tool's actual result later, once the transcode is done. The agent no longer goes silent each time Claude calls that tool.

You need a model that supports async tools. Check the other features in your request before you switch, because some features have limits with async tools and some aren't available with them.